A property manager's internal tool has Claude update rents in a desktop program, and staff want to approve each action. The developer was about to hand-write the loop and the approval prompts. The beta computer toolset in the Claude TypeScript SDK covers both. The driver class `MyDesktop`, a subclass of `BetaAbstractComputerToolset20260801`, takes a `confirm` callback, which is required because its `type` and `key` tools are implemented and left on. The tool runner handles the agentic loop.

```typescript
const client = new Anthropic();
const desktop = new MyDesktop(display, {
  confirm: (ctx) => askUser(`Allow the "${ctx.member}" tool?`)
});
try {
  const runner = client.beta.messages.toolRunner({
    model: "claude-opus-5-6",
    max_tokens: 1024,
    tools: [desktop],
    messages: [{ role: "user", content: "Open the rent ledger." }]
  });
  for await (const message of runner) {
    console.log(message);
  }
} finally {
  await desktop.close();
}
```

`display` and `askUser` are the developer's own code. This `confirm` asks a person before every call the driver runs, and the `finally` block closes the desktop even after an error.